**Q: I set `CLAUDE_CODE_DISABLE_NONESSENTIAL_TRAFFIC`, so Claude Code's optional network calls are all off now, right?**

Not quite. That environment variable opts you out of all non-essential traffic at once, including session quality surveys, but two things fall outside its reach, and each has a separate opt-out:

- **The WebFetch domain safety check**, which looks up a hostname at `api.anthropic.com` before a fetch, is disabled with `skipWebFetchPreflight: true` in settings.
- **Official plugin marketplace auto-install** is disabled with the `CLAUDE_CODE_DISABLE_OFFICIAL_MARKETPLACE_AUTOINSTALL` environment variable.

Be aware of a side effect as well: `CLAUDE_CODE_DISABLE_NONESSENTIAL_TRAFFIC` also disables feature-flag evaluation, which can make Claude Code's Remote Control feature unavailable.